**Submit new > Plugin bundle in the developer portal**

**Submit new** is the control in the developer portal at claude.ai/directory/manage that starts a submission to Anthropic's directory, and **Plugin bundle** is the choice for a plugin. Use it once two conditions hold: the plugin validates, and it has been pushed to a public GitHub repository. Plan and role requirements determine who can submit, so confirm that you meet them first.